**Decision guide: a regulatory-legal digest is too noisy or too quiet**

The setup skill of Anthropic's regulatory-legal plugin (`/regulatory-legal:cold-start-interview`, in the claude-for-legal repository) says that when a digest feels off, the fix is usually in the configuration. It names three settings as the ones people tune most often: the watchlist of regulators, the materiality threshold that sorts items into immediate, digest or FYI, and the check cadence.

**Which setting deserves the first look?** The skill calls the threshold the part to tune. A threshold set too tight makes the user miss things, and one set too loose makes the user stop reading the digests. Running `/regulatory-legal:reg-feed-watcher` produces a filtered digest of rulemaking, guidance and enforcement against the watchlist, which the skill says shows immediately whether the feeds are calibrated to the threshold.

**Which way of changing it fits?**

| Situation | Action |
|---|---|
| A quick change | Edit the plain-text file `~/.claude/plugins/config/claude-for-legal/regulatory-legal/CLAUDE.md` directly |
| One part of the interview needs new answers | Run `/regulatory-legal:cold-start-interview --redo <section>` |
| The whole interview needs repeating | Run `/regulatory-legal:cold-start-interview --redo` |
| It is unclear what is connected | Run `/regulatory-legal:cold-start-interview --check-integrations` |
| A preference is easy to say in words | Say "update my playbook to prefer X" or "change my escalation threshold to Y", and the relevant skill writes the change |

**Is tuning expected?** The skill describes this config, which it calls the practice profile, as something that improves with use. By its account, output that feels off usually signals a position to tune, and the output will say which one. Its stated expectation is: "Ten minutes of setup gets you a working profile. A month of use gets you one that reads like you wrote it yourself."